`--switch-account` is a flag for the **Add compute** command, the command that connects a server, lab machine, or cluster to Claude Science (beta) as your own compute. Put it at the end of the command to switch the Claude account used on that machine:

```
--switch-account
```

Signing out of Claude Code doesn't change the account, so the flag is the way to switch.